**Are cache diagnostics something Claude returns on every request automatically, or do I have to ask?**

You have to ask. Cache diagnostics are opt-in: a request turns them on by including the `diagnostics` object. Nothing else is needed on the first-party Claude API, where the feature is generally available and takes no beta header.

Outside the first-party API, availability is limited. Amazon Bedrock and Google Cloud Vertex AI do not support cache diagnostics. Claude Platform on AWS and Microsoft Foundry are unconfirmed, because the feature's docs page lists neither, so try the `diagnostics` object on those two platforms and confirm it works before relying on it.